A will or power of attorney can sit in a client's file without having been signed and executed, so its presence proves nothing about its status. The same holds for trust agreements and healthcare directives. An estate brief therefore states, document by document, whether each is signed and executed, using what the estate platform's document inventory reports rather than a guess from document type. Anthropic sets this requirement for Claude in the `estate-and-tax-brief` skill, one of the workflows in its Claude for Financial Advisors plugin.